**Scope precedence: one connection, one whole entry**

Scope precedence is how Claude Code resolves a Model Context Protocol (MCP) server that is defined in more than one place. Claude Code connects to the server once, using the definition from the highest-precedence source. It takes that source's entire server entry, and fields are not merged across scopes. Local scope ranks above project scope, for instance, so a local entry replaces a same-named project entry in full.